**Two shortcuts in a smart-home controller**

A smart-home assistant has Claude call functions that read sensors and adjust thermostats. Its developer uses two shortcuts: the code steers which function Claude picks, and it alters request settings partway through a job once the first sensor reading returns. Now she wants Claude to reason before it acts.

Both shortcuts fall under rules that apply when thinking is combined with tool use on the Claude API. Steering the function selection is tool choice, and altering things mid-job is a change during a turn. Claude Platform documents each for the case where thinking is in use. Before setting the `thinking` field, she should list every place where the code sets tool choice or changes something within a turn, and check each against the Thinking with tool use reference.